**Our analysts work in shifts, so we'd love to share one login for the Cyber Verification Program workspace and hand it off. Any problem with that?**

Yes, that breaks the Personal Access rule. At every access level of Anthropic's Cyber Verification Program (CVP), each Approved User must sign in as themselves. Shared sign-ins, seats, sessions, and workload identities are not permitted. The same goes for browser extensions or proxy tools that expose a session to people who are not explicitly Approved Users meeting all the requirements. A related rule, Usage Attribution, requires user profiles to remain enabled on the Granted Workspace, so that each request can be attributed to a named user or a workload identity. Every analyst on the shift rota therefore needs their own sign-in as an Approved User.